# FAQ: who does the waiting in Claude async tools?

*Async tools let an application on the Claude Messages API answer a slow call with `"status": "running"` and send the outcome later. Claude calls the `wait` tool when it has nothing to do or say until a result arrives. The answers below follow Anthropic's Python example loop.*

**Does `max_wait_seconds` make the API end a wait?**
No. The API tells Claude the value, and your code enforces it. The example sets `MAX_WAIT_SECONDS = 600`, the ceiling for holding one `wait` call (leaving it unanswered).

**Can Claude ask for a shorter wait?**
A `wait` call can include a `timeout_seconds` input. The smallest integer wins, and absent or non-integer values are skipped:

```python
timeouts = [call.input.get("timeout_seconds") for call in calls]
limit = min([MAX_WAIT_SECONDS, *(t for t in timeouts if isinstance(t, int))])
```

**Is every `wait` call held?**
Only if the response calls nothing else. Next to any other tool call the limit is 0, and every call, `wait` too, is answered at once.

**What goes in the answer?**
A `tool_result` without `status`. Its text is "A result arrived." if late results were collected, "No news. The wait ended after N seconds." if calls are still running (N comes from `time.monotonic()`), and "No call is running." otherwise. Late final results go in that same `user` message, after the results for the response's own calls.

**What if Claude ends its turn without calling `wait`?**
The work continues while a call is running. The application stores the response, waits for a call to finish and sends the late results in the next request. A second constant, `MAX_IDLE_SECONDS = 1800`, bounds this wait, and it should exceed the time that your slowest tool takes. The loop returns only when no late result arrives.